**Which exception do I catch in Python when a Managed Agents webhook fails verification, and where does the secret get passed in?**

Catch `standardwebhooks.WebhookVerificationError`. For Claude Managed Agents webhooks (beta), the Python SDK's `unwrap()` raises it when the signature is invalid or the payload is stale, meaning more than 5 minutes old. Respond with a 400.

The secret comes from the environment. Set `ANTHROPIC_WEBHOOK_SIGNING_KEY` to the endpoint's `whsec_` secret, and `anthropic.Anthropic()` reads it. Install the extra first with `pip install "anthropic[webhooks]"`. In Flask:

```python
from flask import Flask, request
import anthropic
import standardwebhooks

client = anthropic.Anthropic()
app = Flask(__name__)


@app.route("/webhook", methods=["POST"])
def webhook():
    try:
        event = client.beta.webhooks.unwrap(
            request.get_data(as_text=True),
            headers=dict(request.headers),
        )
    except standardwebhooks.WebhookVerificationError:
        return "invalid signature", 400

    print(event.data.type, event.data.id)
    return "", 200
```